**Q: For bulk edits in Canopy, I take it you send a list of issue IDs plus one shared set of changes?**

Correct. The Canopy build plan, a project management app specification in Anthropic's archived riv2025-long-horizon-coding-agent-demo repository, defines `BulkUpdateIssuesSchema` with two fields. `issueIds` is an array of UUIDs that must contain at least one entry, so an empty list fails validation. `update` is a single object checked against `UpdateIssueSchema`, the Zod schema that makes every create field optional and adds optional `status`, `sortOrder`, `resolvedAt` and `timeSpent`.

```typescript
export const BulkUpdateIssuesSchema = z.object({
  issueIds: z.array(z.string().uuid()).min(1),
  update: UpdateIssueSchema,
});
```

It is written in `shared/src/schemas/issue.ts`.